**I put a custom temp folder for Claude Code in my project's settings and nothing moved. What went wrong?**

The variable for this is `CLAUDE_CODE_TMPDIR`, and Claude Code ignores it in project and local settings. It has to come from your shell, your user settings, or managed settings. In user settings it looks like this, with an absolute path because no shell expands `~` there:

```json
{
  "env": {
    "CLAUDE_CODE_TMPDIR": "/home/you/scratch"
  }
}
```

Expect a subfolder below your path: Claude Code adds `/claude-{uid}/` on Unix and `/claude/` on Windows, and puts its internal temp files there. Without an override, the base directory is `/tmp` on macOS and `os.tmpdir()` on Linux and Windows.